An end user whom Anthropic has stopped serving, with no plan to resume where the measure applies, has nothing to do that would clear it and no expiry to wait for. The corresponding entry in the `enforcement_actions` array of their Claude API user profile therefore always has `null` in both `action` and `expires_at`. The `type` of such an entry is `ban`.